**Memo to finance: what testing our Linked billing app will involve**

*To: Finance. From: Platform engineering.*

We are about to test an app that uses Linked billing, a beta feature of the Claude API. Customers link their organizations to the app, and Anthropic charges them for the requests we bill to them. Four points affect your team.

**The charges are real.** Before launch, only people we name as test users can link. Anthropic charges each tester's organization for the requests we bill to it, on the same basis as any customer. Each person who links while the app isn't live must set a monthly spend cap, and $50 USD is the highest amount allowed.

**Someone in finance could be a tester.** A test user needs the Admin or Billing role in the organization they link, so a colleague with the Billing role qualifies. Running the test and publishing the app are separate jobs that require the Admin role in our organization and an app already set up for Linked billing.

**We may bill ourselves at first.** Until the app is live, a tester can link the organization that owns it, which is ours. One condition needs checking: if Anthropic has limited our organization to billing customers, that link works only while the app's status is **Testing** (unpublished). Once we publish, requests billed through it would get `linked_billing_required`.

**Our payment arrangement affects the launch.** Publishing normally sends the app to Anthropic for review. If Anthropic invoices our organization for its API usage, the app skips that review.

Please tell us whether we are invoiced for API usage and who with the Billing role is willing to test.